**Q: Asana only gives me three fields per record. How do I get the assignee's name and so on?**

Responses from the Asana REST API are compact by default, carrying `gid` (the string identifier), `name` and `resource_type`. The asana-api skill in Anthropic's claude-tag-plugins repository says to expand them with `opt_fields`, a comma-separated list. It uses dot-notation for relations, such as `assignee.name` or `memberships.section.name`, and supports an `(a|b)` group operator. The `gid` is always present.

On GET, append the list to the query string:

```
GET /tasks/{task_gid}?opt_fields=assignee.name,memberships.section.name
```

On POST or PUT, nest it under an `options` object beside `data`. A related option, `opt_pretty=true`, indents the JSON and is for development only.